In a design review, a developer of a chess-training app sketches a diagram in which the opening-research agent's lookups never leave the company's server. His reasoning is that the agent may read only two chess sites and its sandbox blocks outbound traffic.

The diagram is wrong on both counts for self-hosted Claude Managed Agents. Domain lists (`web_tools.allowed_domains` or `web_tools.blocked_domains`) don't limit search queries, so each `web_search` query goes to the search service whatever the list says. The web tools also run outside the sandboxes: the inference provider performs each search and fetch, and a sandbox's network rules don't apply to them.

The corrected diagram shows queries leaving through the inference provider. If the team wants search queries and URLs to stay under its control, it should give the agent web access through its own MCP server instead.